**curl call for List Session Thread Events (Amazon Bedrock)**

List Session Thread Events, the beta Claude Managed Agents endpoint on Amazon Bedrock, can be called with curl as shown below. The command sends a GET request for one thread's events, includes the version and beta headers, and signs the request with AWS SigV4. It reads the region, session ID, thread ID and AWS credentials from shell variables.

```bash
curl https://bedrock.$AWS_REGION.amazonaws.com/anthropic/v1/sessions/$SESSION_ID/threads/$THREAD_ID/events \
    -H 'anthropic-version: 2026-10-21' \
    -H 'anthropic-beta: managed-agents-2026-04-01' \
    --aws-sigv4 "aws:amz:$AWS_REGION:bedrock" \
    --user "$AWS_ACCESS_KEY_ID:$AWS_SECRET_ACCESS_KEY" \
    -H "x-amz-security-token: $AWS_SESSION_TOKEN"
```